**Q: How do matter workspaces affect use-case-triage in privacy-legal?**

For in-house users they are disabled by default, so the use-case-triage skill (privacy-legal plugin, Anthropic's anthropics/claude-for-legal repository) uses practice-level context. The setting is under `## Matter workspaces` in the practice-level CLAUDE.md. When workspaces are enabled and no matter is active, the skill asks the user to run `/privacy-legal:matter-workspace switch <slug>` or say `practice-level`. With an active matter, it loads that matter's `matter.md` for context and overrides, and writes outputs to the matter folder:

```
~/.claude/plugins/config/claude-for-legal/privacy-legal/matters/<matter-slug>/
```

The skill tells Claude never to read another matter's files unless `Cross-matter context` is `on`.